Customers who talk more and open up about their problems give a support team a better chance of fixing them, and Lyft reported exactly this effect. "Our customers were conversing more and opening up about the issues they were having, which then enabled us to solve them better," said Lyft's Elyse Hovanesian. She linked the change to the personality of Claude, the model behind Lyft's AI support assistant, which she said "felt organic."